For a deterministic check, a plugin hook can run a shell command such as a validation script kept in the plugin directory, which `${CLAUDE_PLUGIN_ROOT}` points to:

```json
{
  "type": "command",
  "command": "bash ${CLAUDE_PLUGIN_ROOT}/hooks/scripts/validate.sh",
  "timeout": 60
}
```

The `command` field holds the line to execute, and this example's `timeout` is 60. Anthropic's create-cowork-plugin component schemas, in the anthropics/knowledge-work-plugins repository, name this type the command-based hook.